Requests to `/v1/sessions`, `/v1/environments`, or `/v1/agents` come under the data handling status of Claude Managed Agents (beta). That status makes no carve-out for individual sub-features on one point, and session threads (each agent's own thread in a multiagent session) are treated like the rest. All of them are not eligible for HIPAA.